A tabletop publisher keeps a prompt template in a text file beside the TypeScript script that has Claude draft monster descriptions. The script dies at startup with `ReferenceError: __dirname is not defined`, before any Claude API call is made. The line at fault:

```typescript
fs.readFileSync(path.join(__dirname, "template.txt"));
```

That message means the file is running as an ES module (ESM). Both `__dirname` and `__filename` are undefined there, and touching either one throws at runtime. Since the template's location is relative to the script, the directory has to be worked out from `import.meta.url`:

```typescript
const here = path.dirname(fileURLToPath(import.meta.url));
const template = fs.readFileSync(path.join(here, "template.txt")).toString();
```

`path.join(__dirname, ...)` should never appear in an ESM `.ts` file. Had the template been located relative to the current working directory, a bare relative path would have been enough.